A front-end engineer named Tomás maintains an inventory app for a bicycle parts wholesaler. The app has working code but few design files, and the ones that exist have drifted away from the components in use. His manager asks whether any tool could close that gap and shorten the release cycle.

Tomás finds Wonder, a design plugin in the Claude marketplace whose canvas holds designs as real code. Wonder's listing makes three claims in one sentence: "Generate UI from your code, sync designs and components, and ship faster." The first addresses his missing design files, because the user interface (UI) can be generated from code that he already has. The second addresses the drift between designs and components. The third, faster shipping, is what his manager asked about. All three are Wonder's own statements about its product, and Tomás should present them to his manager that way.